A strong link between two variables in a chart may or may not survive once another factor is considered. Suppose Claude's correlation matrix, built from a CSV uploaded at claude.ai on web or desktop, shows attendance tracking GPA. The user can ask Claude whether attendance still predicts GPA among students in the top quartile of study time, dividing the data by study hours. This test of whether a relationship holds is done by asking Claude to split the scatter plot by a third variable.